A wedding photographer named Tobias wants help writing cold emails to venues, and he keeps answering website inquiries days late. He uses Gmail but has no CRM. Anthropic's Small Business plugin has a skill for each problem, and they need different connectors (links from Claude to his tools).

`outreach-composer` needs Gmail or Microsoft 365 for its connected path, which Tobias already has. Apollo, Clay, HubSpot and Mailchimp are optional. Even with nothing connected it works draft-only, producing text he can paste anywhere.

`speed-to-lead` asks for more: HubSpot plus Mail, where Mail means either Gmail or Microsoft 365. Calendar and RingEx Chat are optional. Because Tobias lacks HubSpot, he would use its fallback and forward or paste the inquiries into the conversation. Either way, the plugin's skills pause before acting, so nothing sends without his say-so.